Anything's Claude-powered agent, which builds software products for non-technical users, maintained a 91-96% success rate according to Anthropic's case study on the startup. The rate applied to complex product builds running from databases to App Store deployment. Three signals went into the measurement: generation completion rates, the agent's own self-reports, and feedback that users gave inside the product.